The worker-classification skill in Anthropic's employment-legal plugin tells Claude, while researching the tests that apply to a proposed worker engagement, to identify any carve-outs or exceptions that may apply. Its examples are B2B (a business-to-business contracting relationship), professional services, construction and referral-agency exceptions. The skill does not supply the content of these carve-outs; it says that every carve-out must come from current research for the applicable jurisdiction.